**Test plan: proving that the attestation allowlist alert fires**

**Preconditions.** The Compliance API is enabled, and a security information and event management (SIEM) system stores the Security posture activities that the Compliance API Activity Feed records. Anthropic's sample detection rules assume both. Each sample is a plain description with a query in no particular query language, so the query below must already be translated for your SIEM.

**Rule under test.** It alerts when an attestation is recorded, changed, saved again, or cleared by someone who is not on your list of people who manage attestations.

```sql
type == "org_security_control_attestation_updated"
AND actor.type != "system_actor"
AND NOT (actor.type == "user_actor" AND actor.user_id IN allowed_user_ids)
```

**Setup check.** Confirm that `allowed_user_ids`, kept in the SIEM, holds `user_id` values. A list of email addresses is the wrong key, because `actor.email_address` is the address the person had when the activity was recorded.

**Steps.**

1. Pick a tester who can attest and whose `user_id` is absent from the list.
2. Pick a control that has no attestation and whose result no one relies on.
3. Have the tester attest to that control.
4. Have the tester clear the attestation. Until this happens, the attestation can change the control's result, which is the reason for the care in step 2.

**Expected result.** The tester is a `user_actor` outside the list, so the attestation and the clearing both match. Only a listed `user_actor` or a `system_actor` passes silently; any other actor fires the rule.

**Timing.** Allow for delay before judging the test, since both activities can take a while to reach the Activity Feed.